**Waiting for a test print before every message**

Hobbyists tune their 3D printers with an assistant on Claude Opus 5.5. Each suggestion is followed by a test print of 10 to 45 minutes, so every turn comes after a wait. The developer's background job pings the API throughout each wait to keep the history stored, and the pings add up.

Switch to the 1-hour duration of Claude prompt caching. On Claude Opus 5.5 and Claude Sonnet 5.5, it is the right choice when a pause of more than 5 minutes precedes every turn and few pauses run over an hour.

Anthropic compared it with keep-alive requests, which refresh the 5-minute cache. On both models they cost a few percent more than the 1-hour duration at 6-minute pauses, and over 50% more at 45-minute pauses. Select the 1-hour duration when the session begins and drop the pings.